A home-made roster at a translation agency stores the ID of every special Claude cap the admin has handed out, and a script fetches them one by one. The resulting table has gaps: translators who never received a special cap are missing, although they are limited too.

The agency is on Claude Enterprise, where the Spend Limits API offers two ways to read limits. `GET /v1/organizations/spend_limits/{spend_limit_id}` takes a spend limit ID and returns that configured limit, which is what the script has been calling. `GET /v1/organizations/spend_limits/effective` answers the question the table is asking: it returns every current member with their effective spend limit (the one that applies after inheritance is resolved), the `source` it was resolved from, and their period-to-date spend.

Building the table from the effective endpoint fills the gaps. Both calls need an Enterprise Admin API key with `read:spend_limits`.